# Reply to a colleague preparing a second Docker Compose upgrade

You asked what repeats each time you upgrade self-hosted Claude Managed Agents on Docker Compose, given that you use agent identity and a separate database role for migrations. Both choices add a step to every upgrade.

Start with the database role. When migrations run under their own role, the servers still need privileges on new tables, and they can't start without them. In `compose.config.yaml`, set `store.migrate_grant_to` to the role that the servers use, which is not the migration role. If you later operate a Kubernetes deployment, the counterpart is `migrate.grantTo` in the server values file.

Agent identity needs two actions. The `agent-identity` directory contains the key that signs agent tokens, so it has to come with you into the new Compose directory:

```bash
cp -a <old-compose-dir>/agent-identity <new-compose-dir>/
```

Put `sudo` in front when root owns the directory. Copying is only half of the job, because your `volumes:` edit must be repeated in the new `docker-compose.yml`.

On timing, do both while the old release is up, and edit only the new release's files. Neither case is an exception to that default.

You also mentioned that a partner team wants its own deployment. Access to self-hosted Claude Managed Agents is granted on request, and the route is the Anthropic account team. Someone who belongs to a Claude Console organization that already has access only needs to sign in to the Claude Console and switch to that organization.